**The transcripts and review roles don't survive a destroy of the others**

A customer who destroys the five retained-data IAM roles of an Enterprise Frontier Safeguards (EFS) Amazon S3 bucket with Terraform also loses the transcripts and review roles. The names give no hint of two groups, since every role is called `anthropic-efs-<role_digest>-<role>`. The link lies in the setup file: the retained-data roles come from `aws_iam_role.anthropic`, and that resource, together with `aws_s3_bucket_policy.retention`, is listed in the `depends_on` of `aws_iam_role.transcripts_and_review`.